**`GET /healthz` on the Claude Code self-hosted runner**

`GET /healthz` is the health endpoint of the runner, the process that executes Claude Code cloud sessions on your hosts in a self-hosted environment (public beta on Team and Enterprise plans). The runner serves it on the configured health port once it has registered and finished its startup checks. From that point the response is `200 OK` whenever the process is alive, regardless of the state of the poll loop. An HTTP probe on this endpoint therefore detects a dead process only.